A remark can be added to a PDF either as a sticky note or as text that is visible on the page itself; the annotation types for these are called note and freetext. For drawn marks, the choices are a rectangle, a circle or a line. These two comment types and three shape types are offered by the `/pdf-viewer:annotate` command of the PDF Viewer plugin, published in the GitHub repository anthropics/knowledge-work-plugins.